**"Our PRs doubled every 45 days. Here's how code review kept up."**

This Anthropic article, dated December 8, 2026, described how Anthropic decides which code changes need a human reviewer. PRs in the title are pull requests, the proposed changes that go through code review. Anthropic reported one headline result covering the Claude Code CLI (command-line interface) and the Claude apps: reverts, meaning changes that were later undone, fell by about two thirds while it landed more than seven times as many changes.